**Handoff note, with commentary: a run made while the developer was away**

Before leaving the office, a developer asked `/claude-api latency-optimize`, from the claude-api skill, to search for speedups in a Claude API invoice extractor, with a $10 budget. The project has no eval, that is, no test of answer quality. The note below was waiting afterward; its figures are illustrative.

> Your application files are untouched. I worked in a copy of the project in a temporary directory and returned three patch files: two changes and the timing code. Current setup: 9 s. Change A adds no cost: 8 s. A plus change B, which raises cost per task by 20%: 6 s. All timings: quality not checked. I spent $9.40 and skipped a further run that would have passed $10.

*The copy.* With the user absent, every change is built and timed in a project copy inside a temporary directory that the session can already write to. A new branch is not used for this.

*The skipped run.* The named budget approved each billed run within $10 and none beyond it. With no budget and no other yes, nothing billed would have run. Had the developer also agreed to start a sibling guide, its sign-offs and billed runs would still have waited for separate approval.

*The two timings.* Seconds, quality and cost share one report. Since the 6 s figure depends on paying more, the 8 s that A reaches alone is shown next to it.

*The label.* "Adds no cost" is a statement about dollars. Change A could still alter the extracted answers, and only an eval could show otherwise. Without one, both changes are proposals and the timings carry "quality not checked".